Last week Fatima set `CLAUDE_CODE_EXPERIMENTAL_AGENT_TEAMS=1` to try something out, then forgot about it. Today she asked Claude Code for routine help on her recipe app and found independent helpers working as a group, although she never requested anything like that.

The variable enables agent teams, an experimental Claude Code feature where a lead session coordinates independent teammates, and enabling it also changes ordinary delegation. Claude may give a name to a subagent (a helper that normally works inside one session and reports back) on its own initiative. While agent teams are enabled, a subagent that Claude names launches as a teammate. A team can therefore form even when the user did not ask for one.

This happens in interactive sessions only. In non-interactive mode with `-p`, a named subagent runs as an ordinary subagent. Teammates also carry a higher token cost, as each is a separate Claude instance.